A sponsor's drug safety associate receives event reports rated on five levels of causality, yet for reporting she needs a yes or no: was this tied to the study treatment?

The clinical-trial-protocol skill, in the healthcare plugin of Anthropic's anthropics/healthcare repository, collapses its attribution scale into two groups for reporting. Adverse events attributed as Possible, Probable or Definite count as related. Those attributed as Not Related or Unlikely count as unrelated. Because investigators are told to choose "Possible" or "Probable" when uncertain, doubtful events fall on the related side.

The grouping matters for serious adverse events (SAEs): unexpected related SAEs require expedited FDA reporting. An SAE rated only "Possible" that is also unexpected therefore goes on the expedited path. The skill's README says its protocols are preliminary and do not replace professional regulatory or legal review.